# Questions and answers: what happens in a Ruby MCP chat session

These answers describe `client.rb`, the Ruby chatbot built in the Model Context Protocol (MCP) "Build an MCP client" tutorial.

**How does the client know which server to use?**
You give it the server script's path on the command line. With the weather server from the MCP server quickstart, that might be `bundle exec ruby client.rb /path/to/weather-server-ruby/weather.rb`.

**What happens before I type anything?**
It connects to that server and lists the available tools. An interactive chat session follows, where you enter queries, watch tools execute and receive responses from Claude.

**Do I have to say which tool to run?**
No. After you submit a query, the client gets the tool list from the server and passes Claude your query plus the tool descriptions. Claude decides which tools to use, if any.

**If Claude requests several tools in one response, which ones run?**
All of them. The client executes each requested call through the MCP server. It then sends Claude the assistant turn and the complete set of results, and attaches the tools to that request again.

**How does Claude learn that a tool failed?**
The client should inspect `isError` on each MCP tool result and pass it along as `is_error`. Code that waits for a failing tool to raise an exception is relying on the wrong signal. The tutorial client reads the flag with `result.dig("result", "isError")`.